The `after_id`, `before_id`, and `page` parameters are the pagination cursors of the Claude apps gateway's spend-limit admin endpoints, and each endpoint takes its own kind. `/spend_limits` orders results by creation and accepts a `spl_…` ID as either `after_id` or `before_id`. `/effective` accepts the opaque `next_page` token from the previous response as `page`. `/audit` accepts the numeric `id` of the previous page's last event as `after_id`. All three paths sit under `/v1/organizations`, with `/effective` and `/audit` nested below `/spend_limits`.